On a Mac or a Linux machine, the recommended way to get Anthropic's terminal-based agentic coding tool is to fetch the `install.sh` script and run it in bash. The command below does both steps and installs Claude Code:

```bash
curl -fsSL https://claude.ai/install.sh | bash
```

Homebrew is also listed as an option for these systems, but the curl script is the one the Claude Code README marks as recommended.